For one total per model across a whole period, query Claude Platform's beta Usage and Cost Analytics API with `group_by[]=model` and no bucket width. The API returns rows rather than buckets, and absent a width it gives one row per combination of grouped values, spanning the full range. Splitting by minute, hour or day happens only on request, since nothing is chosen by default. Ask for it with `time_bucket_width` set to `1m`, `1h` or `1d`, which makes `ending_at` mandatory.